`updated_at.gte` is the list filter to poll with when tracking tags, the user-set labels such as cost codes, on local Claude Code or Cowork sessions in eligible Claude Enterprise organizations. The Claude Compliance API fills `tags` from the session's latest retained Claude API call, so an edit becomes visible only once the session makes its next call. The Activity Feed logs no tag changes for local sessions. Let consecutive windows overlap by setting each bound a few minutes before the previous run's start time.